A consultant who manages Microsoft 365 for a small architecture studio set up the studio's own Entra app for the Claude Office add-in and approved its permissions. Later she added `Calendars.Read`, a delegated Microsoft Graph permission she had missed for Outlook. Now staff see `AADSTS65001`.

The Entra app guide in the claude-for-msft-365-install plugin lists this code as "consent required" and gives two causes. Either *Grant admin consent* wasn't clicked, or a permission was added after consent was granted. Her case is the second, and it calls for a re-grant.

She opens the app registration, goes to *API permissions*, and selects **Grant admin consent for** her tenant again. The same button resolves the first cause. Without admin consent, every user sees a consent prompt, or is blocked if user consent is disabled.